**Briefing: MCP adoption and the case for remote servers, April 2026**

*What MCP is.* The Model Context Protocol (MCP) supplies a common layer between AI agents and outside systems in the form of a protocol. An agent connects to a server that exposes a system's capabilities, with auth, discovery and rich semantics standardized. Anthropic acknowledges that this takes a little more work upfront; the return is portability, since a single remote server reaches Claude, ChatGPT, Cursor, VS Code and any other compatible client in any deployment environment.

*The numbers.* On April 22, 2026, Anthropic reported that:
- The MCP SDKs had recently passed 300 million downloads a month, up from 100 million at the start of the year.
- Its directory held over 200 MCP servers.
- Millions of people used MCP with Claude every day.
- The protocol underpinned Claude Cowork, Claude Managed Agents, and channels in Claude Code.

*Anthropic's explanation.* Production agents increasingly run in the cloud. So do the places where data lives, work is tracked and infrastructure runs, and these are often remote and behind auth, which is where MCP provides the common layer. Systems kept on a private network rather than the public internet are reachable as well: MCP tunnels in Claude Managed Agents use an outbound-only connection, so nothing needs an exposed port or a public endpoint.

*What server builders should do.* Anthropic recommends building remote servers for maximum reach. It describes a remote server as the only configuration that runs across web, mobile and cloud-hosted agents, and the one every major client is optimized to consume.